**What's SOAR?**

SOAR stands for Security Orchestration, Automation, and Response. As Anthropic's Zero Trust for AI agents guide describes today's SOAR platforms, they let security teams do three things: integrate and coordinate security tools that are otherwise separate, automate repetitive tasks, and streamline the workflows used to respond to incidents and threats. The guide treats these platforms as the current generation and names Agentic SOAR, which adds adaptive capabilities for novel situations, as the next one.